**Q: Can I set a five-minute server-side cutoff on a Claude request?**

No, five minutes is below the allowed range. In the Claude API's beta Messages API (`POST /v1/messages`), `server_timeout_minutes` sets how many minutes the server works on the request. It takes an integer from 15 to 60, and the default is 60. The shortest setting looks like this:

```json
{"server_timeout_minutes": 15}
```

Treat the number as an upper bound, because it is not precise. Don't build logic that depends on the server stopping at exactly that minute. A request that is still running at the timeout ends in a `timeout_error`, although enabling the `resumption` parameter can change that ending to `stop_reason: "server_timeout"`.